**Hi! I'm just getting started, and I'd like my agent to work toward a defined result from the moment its session opens. What do I send?**

What you want is an outcome-driven session, and in Claude Managed Agents a single session create call starts one. Place one `user.define_outcome` event in the `initial_events` array, which is the list of events the session processes at creation, and include that event's `rubric`. There's no need to create the session first and send the outcome event in a second request.

Two mistakes produce a 400: leaving out the `rubric`, and including more than one `user.define_outcome`. The agent must already exist, since the create call references it through `agent`, alongside the required `environment_id`.